The advisor tool lets the model doing a task, called the executor, consult a second model. Anthropic checked how often Claude Sonnet 5.5 used it with a Claude Opus 5.5 advisor on September 24, 2026, making one attempt on each of 20 SWE-bench Pro problems. At `high`, its default effort, Sonnet 5.5 consulted on 0 of 20. At `xhigh` it consulted on 3 or 4 of 20, depending on the system prompt, and each consult came on its attempts with the most turns.